**`max_tokens` on Claude Fable 5.2**

In the Claude Messages API, thinking tokens count toward `max_tokens`. On Claude Fable 5.2, a small value can therefore end the response after a `thinking` block and before any text, with this stop reason:

```text
stop_reason: "max_tokens"
```

Requests migrated from Claude Fable 5.1 are exposed if they relied on a prompt line to suppress thinking and fit a small limit, because such a line doesn't keep Claude Fable 5.2 from thinking at `medium` effort and above. Raise `max_tokens` to leave room for thinking, or choose a lower effort level.